`allowRead` is a sandbox filesystem setting introduced in Claude Code 2.1.77. It re-allows read access within `denyRead` regions, so part of an area where reading is denied can be made readable again. In the same release, Claude Code began killing background bash tasks whose output exceeds 5GB, which prevents runaway processes from filling the disk.